`computer_use_demo/loop.py` is the agent loop in Anthropic's computer use reference implementation (`computer-use-demo` in `anthropics/claude-quickstarts`): it calls the Claude API and runs the tools. Alongside it, `computer_use_demo/tools` contains the computer use tool implementations, and the `Dockerfile` defines the containerized environment. A web interface serves the container, loop and tools. To use `computer_toolset_20260801` there, choose a model that supports it, such as Claude Opus 5.6 (`claude-opus-5-6`), and then select the toolset under **Tool Versions** in the sidebar.